**Being specific in prompts for Claude**

Being specific is a prompting technique taught in the Claude Academy course Building with the Claude API, which ranks it among the most effective ways to improve results. A specific prompt does not leave everything to the model's interpretation. It supplies clear guidelines or steps that direct Claude toward the kind of output the writer wants. With a clearer target to aim for, the output improves in two ways: it becomes more consistent, and its quality goes up.